**Reference: `ListenerContext` in the Email Agent Demo**

In Anthropic's Email Agent Demo, a listener is a TypeScript file in `agent/custom_scripts/listeners/` that exports a `config` object (event type and metadata) and a `handler` function (filtering and processing). The system loads enabled listeners on its own and runs them when matching events occur. A handler performs its actions through `ListenerContext`, whose methods fall into three groups.

*Notifications.* `context.notify` takes a message and an options object whose `priority` is `"high"`, `"normal"` or `"low"`.

*Email actions.* Five methods need only an email ID: `archiveEmail`, `starEmail`, `unstarEmail`, `markAsRead` and `markAsUnread`. Two more, `addLabel` and `removeLabel`, need an email ID and a label name.

*AI-powered analysis.* `context.callAgent<ResultType>()` accepts a `prompt`, a `schema` and a `model`. The schema describes the object to be returned, using `type: "object"`, `properties` and `required`. The model is one of `"haiku"`, `"sonnet"` or `"opus"`.

```typescript
await context.notify(message, { priority: "normal" });

await context.archiveEmail(emailId);
await context.starEmail(emailId);
await context.unstarEmail(emailId);
await context.markAsRead(emailId);
await context.markAsUnread(emailId);
await context.addLabel(emailId, "label-name");
await context.removeLabel(emailId, "label-name");

const result = await context.callAgent<ResultType>({
  prompt: "Your prompt with email content",
  schema: {
    type: "object",
    properties: { field: { type: "string" } },
    required: ["field"]
  },
  model: "haiku"
});
```

All of these calls are awaited inside the handler in the examples given by the demo's listener-creator skill, which writes these listeners.